**Q: If I take a server off the SSH allowlist for Claude Desktop, that just stops new connections, doesn't it? People already working there can finish?**

No, they get cut off. Claude Desktop v19.28495.1 (2026-12-15) changed the managed setting `sshHostAllowlist` so that removing a host also closes open connections to it and ends the work running there. Before you remove a host, check whether anyone has work in progress on it, or pick a time when it is idle. The same release took `sshHostAllowlist` out of beta with its default unchanged, and its notes also covered 19.28495.0, which some computers got first.